When the keyword search step of the Claude Cookbook's contextual retrieval guide (September 13, 2024) misbehaves, three Docker commands cover the basic checks:

```bash
docker ps | grep elasticsearch                          # is it running?
docker stop elasticsearch && docker rm elasticsearch    # port 9200 in use
docker logs elasticsearch                               # inspect issues
```

They target the local container started with `docker run -d --name elasticsearch -p 9200:9200 -p 9300:9300 -e "discovery.type=single-node" -e "xpack.security.enabled=false" elasticsearch:9.2.0`, a setup in which security is disabled. That Elasticsearch 9.2.0 container is the prerequisite for the guide's Contextual BM25 code.